**Q: Where do briefs get saved? I want to find them again in a month.**

You choose the location when you set up the Legal plugin's `/brief` skill in Claude Cowork. In the chat bar, pick a place that Claude can read, edit, and save to. There are two options: a working folder in the Claude desktop app, or a project. With one selected, every brief lands somewhere you can find it later. One condition applies if you also run `/brief` as a scheduled task that uses a folder on your computer: keep the computer on and awake, with the Claude desktop app open, so Claude can access that folder.